**`product`**

`product` names the surface that produced a row's cost in `GET /v1/organizations/analytics/user_cost_report`, the legacy per-user cost report for Claude Enterprise. It is null unless product is in `group_by[]`, and can be null on grouped rows not attributable to a known surface. Values include `chat`, `claude_code`, `cowork`, `office_agent`, `claude_in_chrome`, `claude_design`, `claude-tag` (Claude Tag in Slack), `chat_cowork_unified`, `claude_meetings` and `science`. `cc_security_autopatch` is work Claude Security runs for the organization, and some unattributed usage appears as "other".

```bash
curl -G https://api.anthropic.com/v1/organizations/analytics/user_cost_report \
    -H 'anthropic-version: 2026-10-21' \
    -H "Authorization: Bearer $ANTHROPIC_API_KEY" \
    -d 'starting_at=2026-09-01T00:00:00Z' \
    -d 'group_by[]=product'
```